Tailoring the available tools to each account's plan seems unrelated to caching, but it removes all cross-user reuse from Claude API prompt caching. Two users with different tool sets diverge at the very start of the prompt, since tools render at position 0. Shared instructions that come later can't be matched once the opening differs. During code review, this problem shows up as a call like `tools=build_tools(user)` whose returned set depends on the user.